**Q: What does Claude Code actually hand back when asked to write the auth tests in Anthropic's test-driven development example?**

It returns a Python pytest file, `tests/test_auth_system.py`. In the example from Anthropic's guide "Scaling agentic coding across your organization", the request asks for comprehensive tests for a user authentication system. The file imports the code to be tested with this line:

```python
from auth_system import AuthSystem, User, AuthenticationError, ValidationError
```

The tests are methods of one class, `TestUserAuthentication`, and comments divide them into four groups: `# Registration Tests`, `# Login Tests`, `# JWT Token Tests` and `# Password Reset Tests`. Those groups match the four areas named in the request: registration, login, JWT token management and password reset. Individual tests have descriptive names such as `test_register_user_success`, `test_login_success`, `test_generate_access_token` and `test_reset_password_success`.